# Code review: a TypeScript Agent SDK job for Claude Platform on AWS

The change under review adds a CI job that should reach Claude Platform on AWS, the Anthropic-operated Claude API with AWS authentication, through the company proxy.

```typescript
import { query } from "@anthropic-ai/claude-agent-sdk";

process.env.CLAUDE_CODE_USE_ANTHROPIC_AWS = "1";
process.env.ANTHROPIC_AWS_WORKSPACE_ID = "wrkspc_01ABCDEFGHIJKLMN";
process.env.AWS_REGION = "us-east-1";

for await (const msg of query({ prompt: "What's in this repo?" })) {
  console.log(msg);
}
```

**Approach: approved.** Configuring the provider through `process.env` is right. The Agent SDK spawns the Claude Code subprocess and reads the same variables as the CLI. The provider flag, the workspace ID and a credential must be in place before the call, and here the assignments come before `query`.

**Authentication: fine, worth a comment.** The job sets no key, so it signs with SigV4 using credentials from the ambient AWS credential chain. The alternative is a workspace API key, assigned to `process.env.ANTHROPIC_AWS_API_KEY` in the same style.

**Proxy: change requested.** Nothing sends traffic to the proxy yet. Add its address above the loop:

```typescript
process.env.ANTHROPIC_AWS_BASE_URL = "https://anthropic-proxy.example.com";
```

Claude Code will send its normal workspace and authentication headers to that URL. The proxy works as long as it relays them without modification.

**Runner permissions: please confirm.** Should every request come back as `403 Forbidden` or `AccessDenied`, suspect the IAM principal first, since it likely cannot invoke the Anthropic service in this workspace. The role on the runner that starts Claude Code (or on the AWS profile, for a local run) needs both the `aws-external-anthropic` actions and the AWS STS actions that API calls depend on.